**Q: We've put tight rate limits on our agent's tools. That stops an attacker from abusing them, doesn't it?**

It doesn't. Anthropic's "Zero Trust for AI Agents" guide warns that "rate limits are friction, not barriers: they buy time but do not stop a determined agentic attacker." The guide does suggest rate limiting and spending controls against resource exhaustion attacks. Where possible, it adds circuit breakers that halt tool execution when usage exceeds defined thresholds or, if you have implemented attribute-based access control (ABAC), when usage deviates from approved baselines.

For containment, the guide recommends sandboxed execution: container sandboxes and/or microVMs with restricted network access, limited file system mounts and syscall filtering, which contain the impact of compromised tools.